`output-300k-2026-03-24` is a beta header for the Message Batches API that allows up to 300k output tokens. It is supported by Claude Opus 5.5, Claude Opus 5, Claude Sonnet 5.5, Claude Sonnet 5, Claude Haiku 5.5, Claude Opus 4.8, Claude Opus 4.7, Claude Opus 4.6, and Claude Sonnet 4.6. For Claude Opus 4.7, this compares with a maximum of 128K output tokens on the synchronous Messages API.

```
output-300k-2026-03-24
```